Choosing between "you can handle this" and "loop in [X]" requires knowing who in the company signs off on harder AI governance calls. Anthropic's ai-governance-legal plugin gets that from a question asked at setup. Before /use-case-triage, /vendor-ai-review or /reg-gap-analysis advises passing a matter to someone more senior, each one consults the escalation matrix, and the same answer drives the routing logic of every skill in the plugin. The answer is collected by the cold-start interview, the onboarding skill of this plugin in the claude-for-legal repository.